`enableLogByDefault` is the field that the Zoom plugin's SDK logs reference sets to enable logging in Zoom's desktop SDKs, meaning Windows, macOS and Linux. The C++ example pairs it with `logFilePrefix`, assigned the wide string literal `L"zoom_sdk"`, and both are set on `initParam`. The Zoom plugin is a Claude plugin in Anthropic's knowledge-work-plugins repository.

```cpp
initParam.enableLogByDefault = true;
initParam.logFilePrefix = L"zoom_sdk";
```